**Briefing: how `/brief incident` separates what was found from what is missing**

The legal plugin in Anthropic's knowledge-work-plugins repository includes a `/brief` skill that builds reports from connected sources. For an incident brief those sources are email, chat, documents, calendar and CLM, the system that holds contracts. The template shows the reader both the evidence and its limits.

Three parts of the report draw on what the scan found. "Timeline" puts events in chronological order according to the available sources. "Internal Response" relies on email and chat to describe the response activity that has already taken place. "Key Contacts" identifies the relevant people inside and outside the organization who appear in the sources.

The last three parts of the template turn to action and to limits:

```
### Recommended Immediate Actions
1. [Most urgent action]
2. [Second priority]
3. [etc.]

### Information Gaps
[What is not yet known and needs to be determined]

### Sources Checked
[What was searched and what was not available]
```

The action list is numbered by priority, with the most urgent step at the top. The two closing headings answer different questions. "Information Gaps" concerns facts that are still unknown and have to be determined, while "Sources Checked" concerns the search itself, including anything that was not available.

A wider rule stands behind that last heading. In daily, topic and incident briefs alike, the skill instructs Claude to note the gaps prominently when sources are unavailable, so that the user can tell what went unchecked. Briefings from the skill are not legal advice and should be reviewed by qualified legal professionals before being relied upon.